**My build toolchain lives in a container image I maintain. Is there a Claude Managed Agents mode where the agent's shell commands execute there, and does Anthropic have to call into my network for that?**

There is, and it's called a self-hosted sandbox. Create the environment with this `config` in place of the cloud one:

```ts
config: { type: "self_hosted" }
```

The work is then split. Anthropic continues to run the agent loop, and tool execution moves to you: `bash` commands, file operations and code all run in a container under your control. A worker on your side links the two, and it does so by polling outbound, so the connection starts from your infrastructure. Expect other differences from a cloud environment too: the `networking` block doesn't apply, and mounted resources and memory stores behave differently.